**Q: A coworker said there's a link under Claude's Slack replies showing what it's hooked up to. I see it in one channel but not another. Why?**

They mean **Configure**, found in the footer of a Claude Tag reply in a channel. If you're signed in to your Claude organization, clicking it lists that channel's connections, meaning the external services an admin has connected for it. Replies in org-shared channels don't carry a Configure link, which may explain the channel where it's missing. You can also post `@Claude what can you access from this channel?` to find out what it reaches. Claude Tag is offered on Team and Enterprise plans.